**Enterprise `forceLoginMethod` in Claude Code 2.1.212**

`forceLoginMethod`, in its Enterprise use, was enforced more widely starting with Claude Code 2.1.212 (July 17, 2026). Earlier it had applied only to logins in the terminal. The release extended enforcement to four more login paths: the VS Code extension, the SDK, `setup-token`, and `install-github-app`. Terminal logins remained covered.